**Q: I assumed I could call the SaaS review skill in Anthropic's commercial-legal plugin as its own slash command. Is that how it works?**

No. In the anthropics/claude-for-legal repository, the saas-msa-review skill is marked as not invocable by users. Its front matter includes these lines:

```yaml
name: saas-msa-review
user-invocable: false
```

The way in is the `/commercial-legal:review` command. When that command detects a SaaS or subscription agreement, it loads saas-msa-review as reference material. So a contracts manager holding a software subscription agreement runs `/commercial-legal:review`, and the SaaS-specific instructions are brought in from there.